**We reach Claude through a cloud provider rather than Anthropic directly. I assumed thinking between tool calls was limited to the first-party API. Is it?**

It isn't. Interleaved thinking, Claude's ability to reason about a tool result before the next call or answer, has stable availability on all of these platforms:

- Claude API
- Amazon Bedrock
- Amazon Bedrock (bedrock-runtime)
- Claude Platform on AWS
- Claude Models on Google Cloud (Anthropic managed)
- Claude Models on Google Cloud (Google managed)
- Microsoft Foundry

One model-specific caveat applies on each of them. Claude Opus 4.5 and Claude Haiku 4.5 interleave only with extended thinking, which is deprecated, combined with the beta that uses the `interleaved-thinking-2025-05-14` header.